After weeks of reading industry reports, a freight dispatcher with a startup idea wonders what would tell him that the research phase is over. In Anthropic's Founder's Playbook for AI-native startups, that phase is the Idea stage, and its exit condition is finding problem-solution fit.

The Playbook describes problem-solution fit as having established qualitative evidence that the founder is solving a real problem for real people. That evidence comes primarily from real human conversations, and it is established before the founder starts building the thing that solves the problem.

By that standard, the dispatcher's stack of reports does not finish the job. He needs to talk with the people who have the problem and learn from them whether it is real and whether his proposed solution addresses it. Building begins after those conversations have supplied the evidence.